**The stdin JSON that Claude Code hooks receive**

Every Claude Code hook is passed JSON on stdin, containing session information and data specific to the triggering event. Common fields include:

- `session_id`
- `transcript_path`
- `cwd`
- `permission_mode`
- `hook_event_name`

Tool-related hooks receive two more fields, `tool_name` and `tool_input`. Scripts can use this data to make informed decisions about how to respond to the event.